Marta maintains a log-analysis service written in Rust and wants it to ask Claude for summaries of error bursts. Her first attempt hand-builds HTTP requests and parses the JSON replies herself, and she wonders whether Anthropic offers something official for her language.

It does. The Anthropic SDK for Rust gives Rust applications access to the Claude API. It is published on crates.io under the name `anthropic`, and as of version 0.1.0 Anthropic develops and maintains it. Marta should use 0.1.0 or later, because versions 0.0.9 and below were a community-built SDK with a different API. She should also plan for change: the SDK is a public beta, so later releases may contain breaking changes that require edits to her code. Every type, method and Cargo feature is described in the crate's reference on docs.rs.